`output_config` is an optional field of a `fallbacks` entry (`BetaFallbackParam`) in the Claude API's beta Messages API. Its value is a `BetaOutputConfig` or null. It holds output parameters for the fallback attempt that uses the entry's `model`, the substitute tried after a decline for policy reasons. The entry's value is combined with the request's `output_config` one field at a time.

```
output_config: optional BetaOutputConfig or null
```